A `user.interrupt` aimed at a terminated thread is rejected by Claude Managed Agents (beta). The event's `session_thread_id` field names the thread to stop within a multiagent session, and if that thread has already terminated, the request fails with a 400 error. This differs from interrupting a thread that is merely idle with stop reason `end_turn` or `budget_reached`, which is accepted as a no-op.